# Troubleshooting: my company's Claude organization doesn't appear at sign-up

**Symptom.** You start signing up for Claude with your work email address, expecting to join your company's Team or Enterprise organization instead of creating a personal account, but no such option appears. That option comes from organization discovery.

**Discovery isn't enabled.** An admin must enable it before anyone can use it.

**The organization uses single sign-on (SSO).** Discovery is unavailable there, and the existing provisioning settings, just-in-time provisioning included, stay as they are. Enabling discovery requires turning SSO off first.

**Your email domain isn't allowed.** The owner's domain shows on the Domains list automatically. For any other domain, an admin clicks "+ Add domain" under Domains on the Organization and access page, verifies it, and toggles Discoverable on. Personal email domains like Gmail and .edu domains can't be added.

**Related symptom: you asked to join but aren't in yet.** Organizations with instant approval add you right away. If yours requires admin approval, your request went to the admin. You can continue with a personal account until it is approved or denied, as long as "Restrict organization creation" is disabled.

**Other ways in.** Discovery is one of several routes into a Team or Enterprise organization:

- An invite link shared by your admin lets you join directly.
- An admin or an existing member can send you an email invitation.
- An admin can add you directly from admin settings.

If an invite link fails, the admin may have disabled or regenerated it, which stops the old link from working. Ask the admin for a new one.